A dashboard that only displays skills from Claude Platform can be built on `GET` requests alone. Its overview screen calls `/v1/skills`, which the Skills API names List Skills. Opening one skill calls `/v1/skills/{id}`, named Get Skill. Showing that skill's versions calls `/v1/skills/{id}/versions`, named List Versions. Drilling into a single version calls `/v1/skills/{id}/versions/{version}`, named Get Version. Those four calls are the complete set of read operations in the Skills API.